A scheduled plant export can go weeks out of date without anyone noticing, and a shared export folder can pile up months of daily files. For the stale export, Claude is instructed to put the warning prominently at the very top rather than tucking it into a footnote. For the crowded folder, the instruction is to give the user a choice between the newest file and a range of dates, since reading the whole folder is never the default. Both instructions come from `data-consolidate`, the dataset-building skill in the Claude for Manufacturing plugin.